**Whether four cache markers cost more than one on the Claude API**

Adding `cache_control` markers to a Claude request does not by itself raise the bill, because the number of cache breakpoints has no effect on pricing. Charges follow token volume in three categories. Uncached tokens cost the regular input rate. Tokens written to the cache cost 25 percent more than that rate with a 5-minute lifetime, or double it with a 1-hour lifetime. Tokens read back cost a fraction of it, and that multiplier differs by model. Together these rates make up prompt caching pricing.